**What the one-command Entra registration does**

The registration command for the local Microsoft 365 connector in Claude Desktop on 3P, run in Azure Cloud Shell (Bash) by a Microsoft Entra administrator, does three things. It registers the connector's Entra app, approves the app's permissions for everyone in the organization, and prints the tenant ID and the client ID. It does not protect against device-code phishing. The administrator still has to apply a tenant Conditional Access policy that blocks the device-code authentication flow, scoped to All resources.